MCP Apps is the first official extension to the Model Context Protocol (MCP). It lets a tool return an interactive interface, such as a chart, form or dashboard, rendered inline in the chat interface. As of April 22, 2026, the extension was supported in Claude.ai, Claude Cowork and many other AI tools. Anthropic says servers that ship MCP apps tend to see meaningfully higher adoption and retention than servers that return text alone.